**Retrospective: the overnight lease review**

*Context.* An agent on Claude Managed Agents (beta) has dynamic workflows enabled, meaning it can write a workflow and run many agents on one large job. It was asked to find expired leases among several hundred. Its `system` prompt said when to start a run and nothing about how to conduct one. The report came back with unexplained gaps and unreliable "expired" labels, and the run had no deadline of its own.

*First step.* We read the workflow the agent had written before touching anything. That order is the rule when improving on a finished run. The fixes then went into the system prompt, since the agent builds its workflow from what the prompt says.

*Finding 1: no date.* A run's agents don't know today's date or the time, so "expired" had no reference point. We added: "Take the current time inside the workflow and give the date and time to every agent." Our agent has no `bash`, and the line works anyway because the workflow can currently read the clock, in UTC. The API makes no promise about that clock.

*Finding 2: no failure handling.* The prompt never said what to do when one agent fails. We reworded the standard line for leases: "One agent failing must not fail the run. List a lease whose agent failed as not covered."

*Finding 3: no deadline.* Without an instruction, a run's lifetime is 24 hours. The agent can choose a shorter one when asked. This job should take about 20 minutes, so we added "Give the run a one-hour time limit." A good limit is a few multiples of the expected duration and stays under 24 hours.